The booking system at a corporate travel desk accepts exactly four cabin names, and it also takes a list of map coordinates. The developer connecting it to Claude described the cabin as free text and packed the coordinates into one comma-separated string that she splits afterward.

Two complex types in the Anthropic Ruby SDK express these needs directly in an `Anthropic::BaseModel` schema, the class that describes a tool's input or a structured output. `Anthropic::EnumOf[...]` restricts a field to a limited set of values, listed as symbols. `Anthropic::ArrayOf[Type]` declares an array of any supported type, so the coordinates become a list of decimal numbers and airline preferences become a list of strings.

```ruby
class BookingInput < Anthropic::BaseModel
  required :cabin, Anthropic::EnumOf[:economy, :premium, :business, :first]
  required :coordinates, Anthropic::ArrayOf[Float]
  optional :preferred_airlines, Anthropic::ArrayOf[String], nil?: true
end
```